**I assumed Zero Data Retention comes with any Enterprise plan. Is that right, and does it carry over when Claude Code runs on a cloud provider?**

Not quite. With a Claude subscription, Zero Data Retention for Claude Code is for qualified Enterprise accounts, so being on Enterprise isn't enough by itself. Elsewhere it depends on how you authenticate:

- **Anthropic Console and Claude Platform on AWS:** qualified accounts can have it.
- **Google Cloud (Anthropic managed):** it's offered on request, so contact your Anthropic account representative.
- **Amazon Bedrock:** your AWS agreement governs it.
- **Google Cloud (Google managed):** your Google Cloud agreement governs it.
- **Microsoft Foundry:** your Azure agreement governs it.

For those last three, read the agreement you have with the cloud provider.